# Troubleshooting: Claude Code doesn't use the Enterprise Admin Console connection

**Symptom.** A developer signs in to your organization from Claude Code in the terminal, but Claude Code doesn't use the connection on the console's **Connection** page. The computer has its own managed settings beside the console.

**Cause 1: the same address with extra variables.** The managed settings set the same address as the base URL on the **Connection** page, and they also set `ANTHROPIC_CUSTOM_HEADERS` or `CLAUDE_CODE_SKIP_BEDROCK_AUTH` (or your provider's version of that variable). Remove these variables from the managed settings.

**Cause 2: a cloud credential beside a non-provider address.** The console's base URL isn't your cloud provider's own service address, and the managed settings set a cloud credential such as `AWS_ACCESS_KEY_ID` or `GOOGLE_APPLICATION_CREDENTIALS`. Run `/status` in Claude Code to see the credential's name. A VPC endpoint counts as the provider's own service address, so it doesn't trigger this case. On Microsoft Foundry, no base URL counts.

Cause 2 has two fixes. After either one, ask developers to start Claude Code again.

1. **Remove the credential from the managed settings.** Removal doesn't take it back from sessions, background jobs, and programs that already have it. They can keep using it, including at your base URL. If it must stop working on developers' computers, revoke it at your cloud provider too.
2. **Set the console's base URL in the managed settings as well.** Enter the same address, for example as `ANTHROPIC_BEDROCK_BASE_URL`. On Microsoft Foundry, set `ANTHROPIC_FOUNDRY_BASE_URL` in place of `ANTHROPIC_FOUNDRY_RESOURCE`. This fix works only when the **Credential kind** isn't **Identity provider sign-in (OIDC)** and no custom request headers are set in the managed settings or on the **Connection** page.

The second fix puts the same address in both places, so check Cause 1 again afterward.